For its sweep plots, Anthropic's eval-audit-and-sweep skill says to join a model's points in effort order, low to medium to high, and not by their x-axis value. Joining by x-value makes the line zigzag whenever cost or tokens aren't monotone in effort. The skill's example skeleton, which is meant to be adapted, sorts on effort before drawing each line:

```python
pts = sorted(cells_for(model, thinking), key=lambda r: EFFORT_ORDER[r.effort])
xs, ys = [p.x for p in pts], [p.pass_rate for p in pts]
```